Tool hooks, permission hooks and Stop hooks in Claude Code receive two more values as of version 2.1.345: `model` and `context_window.context_window_size`. The release also extended Claude Code's OpenTelemetry data. It added `canonical_model`, which names a model the same way on every provider, along with the cost and context window size of each request, and an event for plugins that don't load.